**A reply to a colleague who is about to write attestation comments in claude.ai**

Hi Marek,

You asked what to know about comments before you start attesting on the Security posture page. Three behaviors matter.

**Your readers include people who have no access yet.** The page does not filter comments by role. Anyone later given **Can view** or **Can manage**, the settings in the **Security posture** row of a custom role, sees what an Owner sees. That covers comments by other members and comments saved before the newcomer had access. It also covers what the page calls "reasons", meaning comments on an accepted risk for an automatic control or an information-only control.

**A save can be refused because of the comment.** You mentioned that you would pass any refused attestation to me, since I am an Owner. That would not help. These refusals ignore role, so they apply to me as much as to you.

**A clear takes the comment with it.** Once an attestation is cleared, its comment is deleted and the deletion cannot be undone. It makes no difference who does it. The people able to clear are Owners, Primary owners, members whose custom role has **Owner access**, and members with **Can manage**, which includes you. A member with only **Can view** cannot clear. Because **Can manage** also allows replacing and deleting comments saved by others, a colleague at your level can change or remove what you write, and you can do the same to theirs.

If you want to keep the wording of a comment, copy it before you clear the attestation.

Regards,
Lucía